**The knowledge-agent skill**

`knowledge-agent` is one of the skills in Cowork Memory, a plugin in the Claude marketplace that provides persistent memory across Cowork sessions. It answers questions by treating accumulated project memory as a knowledge base. The skill is intended for questions such as "why did we choose X", "what's our approach to Y" or "what do we know about Z".